`CMA_INFERENCE__CREDENTIALS__SEND_AS__HEADER` and `CMA_INFERENCE__CREDENTIALS__SEND_AS__SCHEME` are the environment variables for `inference.credentials.send_as.header` and `inference.credentials.send_as.scheme` on a self-hosted Claude Managed Agents server with `inference.provider: gateway`. The first picks the request header that carries the model gateway credential and defaults to `Authorization`. The second picks the word placed before the credential. Its default depends on the header: `Bearer` under `Authorization`, and no word at all under any other header. To keep a scheme under a custom header, set both:

```yaml
inference:
  credentials:
    send_as:
      header: X-Gateway-Auth
      scheme: Bearer
```